Gusto is integrated with Claude for Small Business for payroll prep. According to the partner statement about Gusto in Anthropic's announcement of new workflows and integrations, Claude for Small Business confirms there is cash to cover the payroll run, pulls the hours, flags anything off, and stages the run. The statement adds a condition addressed to owners: "You still review and approve before any action is taken."